Surviving cruft, meaning leftover material still in a prompt carried over from an older Claude model, can push a cheaper model tier under an eval's quality floor. The floor is the minimum score, registered before the search begins, that a configuration has to reach. A measured migration on an ordinary workload showed the effect during a cost-reduction search. With the cruft present, the lower tier at low effort failed. Re-probed at the same low effort with a clean prompt, it passed and turned out to be the cost winner. Effects on another app must be measured on that app's eval.